Yusuf builds mobile apps and wants his prompts in the Claude Desktop app's Code tab to resemble a texting app, with three round corners and a sharper one at the bottom right.

Box properties in a Claude Code mod do this. A mod is a plugin, and it passes a message `style` object to `$.theme.set`. The box properties are `backgroundColor`, `radius`, `borderColor`, `borderWidth`, `shadow`, `fill`, and padding such as `padding` or `paddingTop`. A four-value `radius` list runs top left, top right, bottom right, bottom left, so Yusuf puts the small number third:

```javascript
const style = {
  UserMessage: { backgroundColor: '#1d5fd1', color: '#ffffff', radius: [18, 18, 4, 18], padding: 12 },
}
```

He needs Claude Code v2.1.329 or later in the Code tab. The terminal, VS Code extension, and mobile app won't show the bubble.